`/v1/agents` is the Claude Managed Agents endpoint for the Agent, a persisted and versioned object. Its job is to define what the agent can do and who it is, and that definition has five parts: the model, the system prompt, tools, MCP servers and skills. Order matters when using it. A session, which is a stateful interaction with the agent, refers to the agent by ID, so the Agent must already exist before any session can be started.